**Parallel tool use with async tools in the Claude API**

Parallel tool use is the case in which Claude calls several tools in a single response. On models that support async tools, some of those calls can be async. An async call is one that the application answers right away with a running result (a `tool_result` block with `"status": "running"`), sending the outcome later. The application answers the response's other calls in the same message as the running result. Only a call to a custom tool that the request defines can be async, and the request's `tools` must include the wait tool (type `wait_20261101`).